**Saved widget data disappearing after an app is unlinked**

A Claude-made Android home screen widget can lose its saved data because an app was disconnected in Settings. This affects widgets that use the app directly and widgets fed by a scheduled task configured to read it. The task itself is not stopped by the disconnection. Whatever a task gathered from the user's other connected apps may remain until the widget is deleted. The behavior applies to custom widgets in Claude for Android, in beta for Pro, Max, and Ultra plans.